During remote choir rehearsals, a volunteer's program shows a looping conductor video as its camera picture. The feed sometimes has to halt and later resume, and the volunteer needs the background sending work to follow along.

The Zoom plugin's Windows Meeting SDK guide (partner-built/zoom-plugin in anthropics/knowledge-work-plugins) handles stop and restart of a virtual video source, an `IZoomSDKVideoSource` implementation, with a boolean flag named `running_`. When the SDK calls `onStopSend()`, the flag becomes false, which signals the sending thread to stop. When the SDK calls `onStartSend()`, the flag becomes true and a new detached thread begins the send loop.

```cpp
void onStopSend() override {
    running_ = false;  // Signal thread to stop
}

void onStartSend() override {
    running_ = true;   // Signal thread to start
    std::thread([this]() { SendLoop(); }).detach();
}
```

The signal works because the loop checks the flag; the guide's video example loops on `while (running_ && video_sender_)`.